A small game studio has one build server and wants an agent to check level files whenever a designer asks. The developer needs a process that picks up those jobs and carries them out on that machine.

For a `self_hosted` environment in Claude Managed Agents (beta), the `ant` CLI worker does this with one command:

```bash
ant beta:worker poll
```

With `ANTHROPIC_ENVIRONMENT_ID` and `ANTHROPIC_ENVIRONMENT_KEY` set on the host, the command claims work items from the environment's queue and runs each session in process. A work item is a queue entry that represents a session.

The studio may later want its own code to decide how each job is run. Adding `--on-work` with a script path changes the behavior: the command then calls that script for each work item instead of running the session itself.